An engineer runs an internal dashboard that flags outdated dependencies across a travel company's services. For Anthropic's tools, his script checks PyPI, npm, NuGet and several other registries separately, each with its own parsing code, and it fails whenever one of those lookups changes.

Claude Platform publishes these numbers in one machine-readable place. The latest versions of the `ant` CLI and of Anthropic's client SDKs are available as JSON at this address:

```
https://platform.claude.com/docs/sdk-versions.json
```

It carries the latest versions for the `ant` command-line tool and for the Python, TypeScript, C#, Go, Java, PHP, Ruby and Rust (beta) SDKs. The engineer can replace the separate registry lookups with one fetch of that URL, parse the JSON, and compare the results with the versions his services have installed.